**Q: I've got the list of output files from a Claude Managed Agents session and I'm pretty new to C#. What do I do with each entry to get the actual bytes?**

Skip entries that aren't downloadable, request the rest by ID, and copy each response into a local file. Here `files` is the result of `client.Beta.Files.List`, and `outDir` is a directory you created:

```csharp
await foreach (var file in files.Paginate())
{
    if (file.Downloadable != true) continue;
    using var download = await client.Files.Download(file.ID);
    await using var target = File.Create(Path.Combine(outDir.FullName, file.ID));
    await (await download.ReadAsStream()).CopyToAsync(target);
}
```

The local name is `file.ID` on purpose. `file.Filename` was picked by the agent or by whoever uploaded the file, so keep it out of the path; you can still print it beside the ID. Note that the download call is `client.Files.Download`, while the listing is under `client.Beta.Files`.